**A blank screen on an older installation**

A help desk technician gets two tickets about the same wrapper script, which pipes text into `claude` without `-p` on Windows. One user sees a clear message, `Claude Code can't read the keyboard here`. The other reports an error containing `Raw mode is not supported`.

The Claude Code version can explain the difference. Before v2.1.287, Claude Code started the interface in this situation instead of printing the keyboard message, and then either showed nothing on screen or failed with an error containing `Raw mode is not supported`. The underlying cause is the same: an interactive session was requested while stdin wasn't a terminal.

Both users can run `claude` directly in a terminal without piping its input, or add `-p` to get a printed reply. `Raw mode is not supported` during `claude install` is a separate case.